Ninety days is the validity that the quickstart for MCP tunnels (Claude Platform, research preview) gives the proxy's server certificate. The developer's CA signs it:

```bash
openssl x509 -req -in /tmp/server.csr \
  -CA data/ca.crt -CAkey data/ca.key -CAcreateserial \
  -out data/tls.crt -days 90 -extfile data/tls.ext
```

The request uses RSA 2048 and `CN=${TUNNEL_DOMAIN}`. The extension file sets `subjectAltName = DNS:${TUNNEL_DOMAIN},DNS:*.${TUNNEL_DOMAIN}`, `authorityKeyIdentifier = keyid,issuer` and `extendedKeyUsage = serverAuth`. macOS and Linux users afterward run `chmod 644 data/tls.key` on the key. The signed certificate is saved as `data/tls.crt`.